The `ui-toolkit/web` skill in the partner-built Zoom plugin lays out a learning path for the Zoom Video SDK UI Toolkit in three levels of five steps each. Beginner: read the SKILL.md overview, follow Quick Start - Composite, generate a JWT on the server, join a first session and explore the available features. Intermediate: try Component Mode, add event listeners, customize the theme, add virtual backgrounds and integrate with a framework. Advanced: access the underlying Video SDK, subscribe to quality statistics, handle all edge cases, implement custom layouts and build a production-ready app.